You have published a replacement key after a leak on self-hosted Claude Managed Agents, yet a gateway without the new set still accepts the leaked one. Closing that gap needs action from the owner of each MCP server or gateway. The owner immediately fetches or pastes the new set, confirms that no instance retains the leaked key, and afterward revokes every session or credential issued for your tokens. This is the receivers' share of agent identity leak handling.